`/code-review` is a Claude Code command that reviews code when you run it on your branch. The review takes place in your Claude Code session.

```
/code-review
```

Anyone on any plan can use it. That separates it from Code Review, the similarly named feature for GitHub pull requests, which requires a Team or Enterprise plan.